Suppose you want `~/claude-interrupts.log` to gain a line such as `{"source":"user","reason":"stop"}` each time you press `Esc` while Claude is responding in Claude Code. A command hook that pipes its JSON input through jq produces that line. Attach it to the `Interrupt` event (Claude Code v2.1.335 or later) in `.claude/settings.json`:

```json
{"hooks": {"Interrupt": [{"matcher": "user", "hooks": [{"type": "command", "command": "jq -c '{source, reason}' >> ~/claude-interrupts.log"}]}]}}
```

The `user` matcher restricts logging to that source. Remove `matcher` to capture the other sources as well.